Suppose a PostgreSQL database named `analytics` runs at `prod.db.com` on port 5432, and you want Claude Code to query it without any ability to change its contents. Build the connection string around a read-only database user, then hand that string to DBHub, a Model Context Protocol (MCP) server, through `--dsn`. The shell command that sets this up as a stdio server called `db` is `claude mcp add`:

```bash
claude mcp add --transport stdio db -- npx -y @bytebase/dbhub \
  --dsn "postgresql://readonly:pass@prod.db.com:5432/analytics"
```